**Q: I always assumed that `.data` on a list response held everything. But `client.messages.batches.list(limit=20).data` in the Anthropic Python SDK is missing some of my Message Batches. Is that a bug?**

No, `.data` holds only the items on the current page of results, so reading it gives you part of the set whenever there is more than one page. To get everything, iterate the object that `list()` returns, and the SDK fetches the following pages for you:

```python
for batch in client.messages.batches.list(limit=20):
    print(batch.id, batch.processing_status)
```

This behavior is called auto-pagination. It applies to the return value of any `list()` call in the Anthropic Python SDK, and Message Batches are just one example. Remove the `.data` access from your loop and the missing batches will appear.